**Q: I'd rather not host tool execution or track agent state myself. What does Anthropic offer, and can I count on it everywhere?**

Look at Claude Managed Agents, which is in beta. It is an Anthropic-hosted surface for stateful agents managed on the server. Anthropic hosts the tool execution, agent configs persist, and every session gets a sandbox of its own.

Availability is the catch: some platforms don't support Managed Agents. On those, the alternative is the Messages API with tool use. Check your target platform before committing to a design. The `claude-api` skill, an open-source Agent Skill bundled with Claude Code, documents these deployment constraints, including which platforms support Managed Agents.